**Q: In my Zoom Video SDK web app I'd love to show a little "the host muted you" message, but only when the user didn't mute themselves. Can I tell those apart?**

You can, through the optional `source` field of `current-audio-change`, the Zoom Video SDK for Web event that fires when local audio state changes. According to the events reference in the partner-built Zoom plugin for Claude, `active` means a user action. `passive(mute one)` means the host muted the local user, and `passive(mute all)` means the host muted everyone. Plain `passive` points the other way: it means the host unmuted the local user. For your message, check for `passive(mute one)` or `passive(mute all)`, and remember that `source` may be missing from the payload.